**Our Go pipeline marks a Managed Agents run as failed if the output file isn't listed the moment the session goes idle. It's flaky. Is the agent losing files?**

The check may simply be running too early. After a Claude Managed Agents session goes idle, its output files can take a few seconds to be listed, so a file that is absent from the first listing may be on its way.

Change the pipeline to retry before it declares failure: wait briefly, then repeat the session-scoped listing and look for the file again. In the Anthropic Go SDK, that means calling `client.Beta.Files.ListAutoPaging` afresh with `ScopeID: anthropic.String(session.ID)` and `anthropic.AnthropicBetaManagedAgents2026_04_01` in `Betas`.